**Pointing the manifest at the folder, not the file**

Lucía, a game developer, lists her level-review skill in the `skills` entry of her Claude Code plugin's manifest, `plugin.json`. She reasons that the instructions live in one Markdown file, so she writes the path all the way down to it: `./skills/level-review/SKILL.md`. Claude Code reports:

```text
path is a file; skills entries must be directories containing SKILL.md
```

In a Claude Code plugin, each skill is a directory that contains a `SKILL.md` file. The `skills` entry has to name that directory, and an entry that names the file itself produces this message.

Lucía drops the file name, so the entry points at `./skills/level-review`, the directory holding her `SKILL.md`. Manifest paths are relative to the plugin root and start with `./`, so the rest of the path stays as it was.